A support engineer at an app vendor notices that a customer is no longer linked and wants the time and the cause. In the Claude Platform OAuth beta, both come from the `GET /v1/user_profiles/{id}` response once the profile's `connection_status.type` is `disconnected`. The cause might be `revoked_by_admin` or `revoked_by_app_owner`, but those two are given only as examples, so code shouldn't treat them as the full set. The time that the last connection ended is in `last_revoked_at`, and the cause is in `last_revoked_reason.type`.